**`"onFailure": "continue"` in Claude Code on Windows without Git Bash**

`"onFailure": "continue"` lets a call go ahead when its hook fails, which matters in Claude Code on Windows without Git Bash, where a failed shell-form command hook can otherwise block. The value can't tell a warning from a crash: on exit code 1 the call proceeds either way. A hook that warns but must block when it crashes needs `"onFailure": "block"` (v2.1.295 or later) and exit 0 at its warnings. On `PreToolUse`, it shows the warning by printing one JSON object to stdout:

```json
{"systemMessage": "Warning: review this command"}
```